**Writing a runbook entry for "MCP tunnel setup token missing or rejected" in Claude Enterprise. What order do the steps go in, and when do we escalate?**

Use four steps, in this sequence:

1. Ask an Owner (Owner or Primary Owner) to create a setup token for this tunnel under **Setup tokens**.
2. On Helm, store the token in the `tunnel-setup` Secret. Docker Compose users skip this, because setup prompts for the token there.
3. Run setup.
4. After setup passes, have an Owner revoke the token.

Escalate when the replacement token fails the same way the previous one did: contact your Anthropic account team at that point. Note in the runbook that research preview tunnels follow these steps only on release 3.0.0 or later.